**My eval suite is a mix: some multi-turn chats, some screenshots, some cases that call code execution or an MCP connector. Must I sort these into separate Claude batches?**

You can submit them together. The Message Batches API processes each request independently, so one batch may hold different request types. Almost anything valid for the Messages API is allowed: vision, system messages, multi-turn conversations, extended thinking, and tool use with all server tools (web search, web fetch, code execution, MCP connectors, advisor and tool search). Most beta features work too, including Resumable Messages, a beta feature for continuing a long response in a later request. "Almost" matters: a few parameters, such as `stream: true`, `speed` and `fallbacks`, return a validation error in a batch.